The `update` and `remove` methods under `client.organization.workspaces.members`, in the Claude Admin API's Python SDK, change a workspace member's role and take a member out of a workspace. Each accepts the user ID as its positional argument and the workspace as the `workspace_id` keyword. The sibling methods `add` and `list` differ: their positional argument is the workspace ID.

```python
client = anthropic.Anthropic()

member = client.organization.workspaces.members.update(
    "user_01WxYzAbCdEfGhJkMnPqRsTu",
    workspace_id="wrkspc_01JwQvzr7rXLA5AGx3HKfFUJ",
    workspace_role="workspace_admin",
)

removed_member = client.organization.workspaces.members.remove(
    "user_01WxYzAbCdEfGhJkMnPqRsTu", workspace_id="wrkspc_01JwQvzr7rXLA5AGx3HKfFUJ"
)
```